A textile mill photographs fabric rolls at 6000x4000 px and asks Claude to point out weaving flaws. Small batches go through. When an operator submits 30 photos at once, the Claude API answers with an `invalid_request_error` that mentions "many-image requests".

Two dimension rules explain this. Any image sent to Claude may measure at most 8000x8000 px. Once a single API request holds more than 20 images, a tighter per-image dimension limit takes over, and it covers all images in that request, including the first 20. An image over the tighter limit is rejected, and the error message states the current limit in pixels, so the developer can read the number from it.

The mill has two fixes that work on every platform. It can shrink each photo until neither side exceeds 3,000 px, or send no more than 20 image and document blocks per request.